**Refusing or approving a waiting tool call in Python**

An agent in Claude Managed Agents (beta) is waiting to create an issue in the production project, and you want it to use staging instead. Refuse the call with `"result": "deny"` and put the reason in `"deny_message"`. To approve a call, use `"result": "allow"` and leave the message out. In the Python SDK, either answer is a `user.tool_confirmation` event passed to `client.beta.sessions.events.send`:

```python
client.beta.sessions.events.send(
    "sesn_011CZkZAtmR3yMPDzynEDxu7",
    events=[
        {
            "type": "user.tool_confirmation",
            "tool_use_id": "sevt_011CZkZcNqT9bT4Xuw6Zr3Mo",
            "result": "deny",
            "deny_message": "Do not create issues in the production project. Use the staging project.",
        },
    ],
)
```